MCP servers, Git repositories, and environment variable credentials each need a server setting on a self-hosted Claude Managed Agents server, and each blocks one action until you set it up:

- MCP servers: you can't save an agent that names an MCP server.
- Git repositories: you can't create a session with a `github_repository` resource.
- Environment variable credentials: you can't create an `environment_variable` credential.